**Who can ask about a repository, and where**

A question about a GitHub repository may work in one Slack channel and not in another, because access in Claude Tag is arranged channel by channel. An admin grants each repository to the channels that need it, and code questions are limited to those places. Every person in a granted channel may ask by default. Limiting that group is also an admin's job, done by restricting who can use Claude.